**Reads and jobs in a report-only portfolio system**

Anthropic's Claude for Financial Advisors plugin gives advisors ready-to-run workflows for Claude Cowork that draw data from their firm's tools through third-party connectors. One of its rule files, `partials/rules/report-only-systems.md` in the GitHub repository anthropics/claude-for-financial-advisors, deals with a particular kind of portfolio system. The tools of such a system can identify households and accounts, look up a current value and run reports, but they return no structured holdings.

The rules sort what Claude can do in such a system into two classes. The first class is reads, which go ahead without confirmation from the advisor. It contains searching for a household or account, looking up its current value, owner or address, listing the reports on offer, and reading a report's parameters.

Running a report falls in the second class, because it is a job in the system rather than a read. The rules attach three duties to it. Claude is to confirm with the advisor before the run, to say roughly what the report will contain, and to say what is happening while the run is under way instead of waiting in silence.

A lookup that needs no confirmation still has a limited meaning. The rules state that a current value is not holdings, performance, allocation, drift, gains, fees or flows. None of those seven things is ever to be inferred from a current value, and none is to be inferred from a report either.